Learners who want to test what they know about the Claude API get eight quizzes in one Claude Academy course, along with a completion badge listed as the last item in its outline. Two sections, one on RAG (Retrieval Augmented Generation) and agentic search and one on Anthropic apps, have no quiz of their own. Quiz number eight is named the Final Assessment, and the course that holds all of them is "Building with the Claude API".